# Runbook: upgrading a Helm MCP tunnel install named `tunnel-east`

Upgrade commands for Claude Enterprise MCP tunnels assume the install name `mcp-tunnel`. An install with a different name substitutes its own in every step and command, including those on linked pages, unless a step says otherwise. This runbook covers a Kubernetes install called `tunnel-east` that already runs release 3.0.0 or later, and it starts after the new release has passed signature verification.

**1. Render before applying.** From the directory that holds `values.yaml`, use the verified chart version and digest:

```bash
helm template tunnel-east \
  oci://us-docker.pkg.dev/anthropic-public-registry/charts/tunnel:<chart-version>@<chart-digest> \
  -n tunnel-east \
  -f values.yaml > rendered.yaml
```

Confirm first that the named install isn't a research preview install of chart 2. Chart 3 must not be deployed over one, and with Argo CD or applied `helm template` output nothing prevents the replacement.

**2. Inspect the images.** Read every `image` in `rendered.yaml`. Each one needs a digest that you either verified or built for this release. Stop if any image fails that test.

**3. Apply and record.** Follow the procedure for applying a change, using the new chart version and digest. Write both values down, because later changes to `tunnel-east` will need them.

**4. Test.** Finish by testing the tunnel with a tool call.

**5. Repeat.** The upgrade is done once per install of the tunnel stack. If the team also runs `tunnel-west`, it gets its own pass through the upgrade steps under its own name, ending with its own tool call.